**How do I format scopes, and how do members stay connected?**

*Filling in the Tunnel OAuth configuration form for an MCP server behind our Claude Enterprise tunnel. Is the scopes box comma-separated? And is there something I should add so that people remain connected?*

Use spaces rather than commas. **Requested scopes** is the list that Claude asks for when a member signs in, for example:

```
openid docs:read docs:write offline_access
```

To keep members connected, check your authorization server's metadata for `offline_access`. When the metadata lists that scope, add it to the field. Review the list before handing it to an Owner, because the setting's values are fixed once the connector is added.